`CountTokens` is an Amazon Bedrock API, and it is the route to token counting for Claude on the `bedrock-runtime` endpoint. You call it with an AWS SDK. Coverage is limited to select models, so confirm that the Claude model you use is one of them before building on it. `bedrock-runtime` is the Bedrock endpoint that also provides the `InvokeModel` and `Converse` APIs for sending requests to Claude.